SQL or Python code that may be reused can be documented with a header stating its purpose, assumptions and output, together with the analysis name, who wrote it, when, from which data, and when it was last validated and with what result. A sample of such a docstring, written for a monthly cohort retention analysis, opens with the lines below. It comes from the `/validate-data` skill in Anthropic's Data Analyst plugin.

```
Analysis: Monthly Cohort Retention
Author: [Name]
Date: [Date]
Data Source: events table, users table
Last Validated: [Date] -- results matched dashboard within 2%
```